**Q: Every lab installs these programs differently. How is the Binder Gauntlet session supposed to know where mine live and how to launch them?**

You tell it in a one-page file called `TOOLS.md`, written from the `TOOLS.md.example` template that comes with Anthropic's `binder-gauntlet` skill. The file should say four things: where the GPU work runs, how to call each tool, where the weights are and how much GPU memory each tool needs. In the Binder Gauntlet workflow, Claude reads this file first and writes every tool call from it.

With the `anthropics/life-sciences` repository cloned to `~/life-sciences`, copy the template into your working folder and then fill it in:

```bash
cp ~/life-sciences/binder-gauntlet/TOOLS.md.example TOOLS.md
```